`tool_name` is a read-only String under `items.resource.connector_tool` in the `anthropic_beta_rbac_role_permissions` data source of the public beta Anthropic Terraform provider. It holds the published name of the connector tool that a permission applies to. If that name contains characters outside `[a-zA-Z0-9_-]`, or collides with a reserved form, it is server-encoded into a stable `{prefix}_{32-hex}` form. The encoded value is a shortened readable prefix of the name plus a hash, and the published name is not recoverable from it.